**Q: New here. What patterns does Claude Code's file finder understand, and does it return every match?**

The Glob tool, which finds files by name pattern, uses standard glob syntax, with `**` for matching through directories recursively:

- `**/*.js` finds `.js` files at any depth.
- `src/**/*.ts` finds every `.ts` file under `src/`.
- `*.{json,yaml}` finds `.json` and `.yaml` files.

It doesn't always return everything. Results are ordered by modification time and capped. When a search reaches the cap, the result carries a truncation flag, which tells Claude it can retry with a narrower pattern. Glob is a default tool on Windows. On macOS, Linux, and WSL it is absent by default, and one way to restore it is naming it in `--tools` or `--allowedTools`.